Leila leads a backend team that splits work among several agents in Claude Code. She wants each agent's assignment written down: who it is, what it waits on and who it reports to.

The plugin-settings skill in the plugin-dev toolkit offers an agent state file template for this, saved as `.claude/multi-agent-swarm.local.md`. Its frontmatter, the YAML between the `---` lines, stores the agent's state:

```markdown
---
agent_name: database-implementation
task_number: 4.2
pr_number: 5678
coordinator_session: team-leader
enabled: true
dependencies: ["Task 3.5", "Task 4.1"]
additional_instructions: "Use PostgreSQL, not MySQL"
---
```

The markdown body holds the task assignment itself, in sections titled Requirements, Success Criteria and Coordination. In the template, the task is a database schema, the success criteria include passing tests, and the Coordination section tells the agent to report status to the session 'team-leader'. Leila keeps that structure and replaces the values with her own.